**A true flag is usually an option, sometimes an obligation**

A school-newsletter writer on claude-opus-5 gets a refusal after two paragraphs, with `stop_details.fallback_has_prefill_claim` equal to `true`. The editor would prefer one consistent voice, so the developer wants the fallback model to write the article from scratch.

Fallback credit (beta) permits that. When the flag is `true`, resending the unchanged request with the `fallback_credit_token` redeems just as a continuation does. The exception is a refused request in which server tools or MCP tools had already run; then the unchanged request doesn't redeem, and the retry has to continue the response by including the refused `content`.

The developer's parser needs one more branch. On some cloud platforms `fallback_has_prefill_claim` can be missing altogether while the token has a value, so reading it as a required key would throw an error and lose a usable token.